**Matching a note to the tool call it introduces**

To caption a tool call with Claude's note about it, a Claude API client looks at the block immediately ahead of the `tool_use` or `server_tool_use` block. On supported models such as Claude Sonnet 5.6, the note sits in that position, later than any reasoning block, and is not merged into the reasoning. It is a distinct `thinking` block, separately signed:

```json
{
  "type": "thinking",
  "thinking": "Tokens in auth.py last an hour. Checking whether session.py refreshes them.",
  "signature": "Es8CCkYICxIM..."
}
```

This block is a progress update, a beta feature.